**Hi all! I've got a big backlog of product descriptions to generate with Claude Opus 4.6 and a small budget. Is there a cheaper way than paying list price?**

Send the work through the Batch API. On Claude Opus 4.6, batch requests get a 50% discount, and it covers input tokens as well as output tokens. The base prices are $5 per million input tokens (MTok) and $25 per million output tokens, so batching brings them to $2.50 and $12.50. Suppose the backlog uses 4 million input tokens and 8 million output tokens. At base prices that is $20 plus $200, or $220 in total. Through the Batch API, the same token counts cost $110.